**Q: Before I run the AI scan on our portfolio, is there anything I should be ready to answer that might not be in the board decks?**

Prepare two answers. The `ai-readiness` skill in the private-equity plugin of Anthropic's anthropics/financial-services repository tells Claude to ask both questions up front if the materials don't make them obvious.

The first is how much hold period remains for each company, meaning the time left before exit. The skill's reason for asking is that AI payback matters less 12 months from exit. The second is whether any portfolio company has already deployed something that worked. If your quarterly updates and financials already make these points clear, the skill has no need to ask.